After an SDK upgrade, a PHP ticketing site for a regional theater crashes as soon as it sets up its Claude API connection. The startup code hands the client both a key and a token, "just in case."

```php
$client = new Client(apiKey: $key, authToken: $token);
```

In v1 of the Anthropic PHP SDK, the release for API version `2026-10-21`, `Anthropic\Client` holds a single credential: `apiKey`, `authToken`, or `credentials`. The line above throws `\InvalidArgumentException` with the message "Pass at most one of `apiKey`, `authToken`, or `credentials`. Received `apiKey`, `authToken`." Earlier versions accepted both, sending the key as `X-Api-Key` and the token as `Authorization`.

The fix is to drop one argument or make it `null`. Blanking it does not work, since an empty string still counts as passed. For the same reason, `new Client(apiKey: '')` builds a client that sends no credential at all.